Four columns describe every tool binding in Anthropic's On-Call Kit: Capability, Bound to, Probe result and Notes. Eight rows fill the table, running from `metrics`, `logs`, `pager` and `code` through `alert-channels`, `incidents`, `deploys` and `flags`. Above them, a header records when the file was generated, which channel it covers, and "Probed by: oncall-setup". This layout belongs to the `STACK.md` template in the anthropics/oncall-kit repository, the file that maps capabilities to tool connections.